Anthropic's article on the key benefits of agentic coding attributes the speed of AI agents to eliminating cognitive overhead in complex codebases. A simple feature might touch dozens of files: the API endpoint, data models, validation logic, database queries, frontend components and tests. According to the article, agentic systems trace how a user action flows from the frontend through API layers to database queries and back, identify every location where a data structure change must propagate, and understand which tests need updating when an API contract changes. It says agents complete in minutes what takes a developer hours of investigation.